A water utility's developer has downloaded a Google Cloud service account's key file so that Claude can read sensor exports. She is unsure whether to send a file path, a parsed object or the contents, and how to list permissions.

For a `gcp_service_account_key` credential in a Claude Tag Bundle, the Claude Tag API (beta, Claude Enterprise organizations only) requires two fields in `auth`. The secret `key` field takes the text of the JSON key file as a string. The `scope` field takes one or more OAuth scopes, with spaces between them when there are several. In Python:

```python
from pathlib import Path

auth = {
    "type": "gcp_service_account_key",
    "key": Path("service-account-key.json").read_text(),
    "scope": "https://www.googleapis.com/auth/devstorage.read_only",
}
```

Here `read_text()` supplies the file's contents unparsed, and the scope string holds a single entry.